An MCP authorization server that starts sending an issuer identifier in its authorization responses leaves the existing response fields, such as `code`, as they were and sends one more value next to them. That extra value is the `iss` parameter from RFC 9207, and SEP-2468, the Model Context Protocol proposal created 2026-03-25, calls it additive on the wire. The wire format only grows, but client behavior does change, because MCP clients must validate `iss` against the issuer they expected.